**A big backlog and a reduced rate**

An auction house has forty thousand old lot descriptions to rewrite for its online catalog. It already has a discount, and its developer intends to run the whole backlog this weekend through the company's Google Cloud project, assuming the lower price can be matched up with the bill later.

That assumption is wrong for Claude Models on Google Cloud (Anthropic managed), the Claude API that Anthropic runs and Google Cloud bills. A discount can't be applied to past usage.

The first task is therefore a conversation. A customer with an existing discount should contact their Anthropic or Google Cloud account representative before starting any setup step. That means before the Google Cloud Marketplace subscription, which is step one, and well before the backlog job sends its first request.